**How far a deletion permission reaches in a Cowork local folder**

Imagine that Claude, working in a local folder during a Claude Cowork session in Claude Desktop, asks to permanently delete `old-draft.txt`. Agreeing doesn't limit Claude to that file. From then until the session ends, every other file in the folder falls under the same permission, and anything deleted is gone with no way to restore it. The button that grants this folder-wide, session-long permission is **Allow**.